**Q: Our plan has a fixed number of purchased seats in more than one tier. I assumed that I'd pick the tier when inviting someone through the Claude API, and that it would buy an extra seat if we ran out. Is that how it works?**

Neither assumption holds. On plans that draw members from a finite pool of purchased seats, an invite created with `POST /v1/organizations/invites` (the Create Invite endpoint) automatically consumes a seat from the lowest tier that has availability. The request has no seat-tier parameter, so the tier cannot be chosen in the call.

When no seat is free, the API does not purchase one for you. The request fails with a 400 error. A script that invites many people on such a plan should expect that 400 once the pool is used up.